After an introductory session in which he followed a single flaw from a scan to a draft fix, a security engineer wonders what to do about the fact that his real job involves many findings at once. That single-flaw exercise was Level 1 of Anthropic's workshops. The next step is "Claude for Security Leaders, Level 2: From Findings to Fixes at Scale", in which attendees hand Claude a bigger project. The project has four parts: putting a threat model to work, burning down a realistic scanner backlog, fixing findings with tests and pull requests, and hunting down every other place the same flaw lives. Anthropic's tagline for the workshop is "Run security with Claude, not just a scan."